Every Friday, a release coordinator launches Claude Code with a dedicated agent running the whole session, then types the same opening request. The agent is defined in a subagent file, and its `initialPrompt` frontmatter field can submit that request for him.

```yaml
---
name: release-captain
description: Coordinates the weekly release
initialPrompt: Summarize the changes since the last release.
---
```

Claude Code auto-submits the text as the first user turn when the agent runs as the main session agent, which happens through the `--agent` flag or the `agent` setting. Commands and skills in the text are processed. If he also supplies a prompt of his own, the `initialPrompt` text is prepended to it. Claude Code ignores the field for plugin subagents, meaning those that come from an installed plugin.